**Q: Don't I need a bootstrap server to set the deployment display name in Claude Desktop? We only have MDM.**

That belief is out of date. Claude Desktop v1.25927.0 (2026-08-04) let three keys accept values from MDM and from a local configuration file, in addition to a bootstrap server (the server that delivers remote configuration). The three keys are `deploymentDisplayName`, `deploymentDisplaySubtitle`, and `claudeAiImport`, the history import setting.

With that release or later, your MDM-only setup can supply the display name and subtitle through a plist or the registry. A bootstrap server remains a valid way to deliver all three keys.